Before downgrading to a cheaper model, the founder of a brewery-inventory agent notices that every turn resends the system prompt, the tool definitions and all prior turns to the Claude API. A 40-turn stock reconciliation sends its first turn 40 times.

Prompt caching should come before any model change. It does not stop the resending; it reprices already cached content to the model's cache-read rate, a small fraction of base input, without lowering output quality. In Anthropic's measurements it was the largest single cost lever on every model and benchmark tested, cutting agent-loop cost several-fold at high hit rates. Those results are directional, so measure the project's own numbers.

The robust shape for an agent loop has two parts: one explicit breakpoint (a `cache_control` marker) on the static prefix, plus top-level automatic caching for the growing tail of the conversation.